**Review schedule of the External Researcher Access Program**

Anthropic's External Researcher Access Program, which provides free API credits for high-priority AI safety and alignment research, has its submissions evaluated on the first Monday of each month. The schedule helps Anthropic manage the program sustainably. If the timeline is a significant obstacle for an applicant, nothing blocks that applicant from purchasing API credits in the interim.